`toBuilder()` turns the current request parameters of the Java SDK's tool runner (a beta Claude API helper for tool-calling loops) into a builder, so one value can be changed and the rest kept. The built result goes to `setNextParams()`. The runner drops the message it just yielded and sends the new parameters unchanged on the next iteration. The surrounding test detects a turn truncated at the token limit.

```java
if (BetaStopReason.MAX_TOKENS.equals(message.stopReason().orElse(null))) {
    long doubled = Math.min(runner.params().maxTokens() * 2, 8192);
    runner.setNextParams(runner.params().toBuilder().maxTokens(doubled).build());
}
```